**Reviewer's questions for a draft initiation report**

Anthropic's anthropics/financial-services repository states that its agents draft analyst work product for review by a qualified professional and do not make investment recommendations. A reviewer can check a draft against the report template of the initiating-coverage skill, in the equity-research plugin, by asking the following.

*Do the projections state their assumptions?* The template lists four kinds: what drives revenue growth, how margins progress, CapEx (capital expenditure) as a percentage of revenue, and working capital.

*Are the three projection charts present?* They are a revenue bridge of growth drivers, a margin waterfall tracing the path to profitability or margin expansion, and the trajectory of free cash flow.

*Does the market sizing reach the company?* Total addressable market (TAM) should appear for 2025 and 2030, with its compound annual growth rate, a segment breakdown and a growth chart. The draft should then step from total TAM through serviceable TAM and realistic share to implied revenue potential.

*Is each of Porter's Five Forces rated and explained?* New entrants, supplier power, buyer power, substitutes and industry rivalry each need High, Medium or Low with a reason. Three key trends follow, each with its description and impact.

*Do the valuation weights match?* On pages 32-34, the summary gives 50% to discounted cash flow (DCF) analysis, 30% to trading comparables and 20% to precedent transactions. Implied ranges and weighted values lead to a weighted average price target.

*Is the DCF sensitivity a heat map?* The template calls this format critical: a two-way table in dollars per share, crossing weighted average cost of capital with terminal growth rate, shaded green (higher) through yellow to red (lower), with a source line. Its example spans 8.0% to 12.0% in rows and 2.0% to 4.0% in columns.